## Enforcing file size and type for uploads from Claude

An MCP server that wants only PDFs up to 50 MiB has to test both conditions itself, and it should also spell them out in the argument's `description`, as in `"A PDF of up to 50 MiB."`. The schema's limits don't replace that check. An oversized file can be refused by Claude before any tool call, but the list of types merely hints at what the tool wants. Those two settings are `maxSize` (52428800 in this case) and `accept` (`["application/pdf"]`), both inside `x-mcp-file`, the marker of a file argument under the experimental `io.modelcontextprotocol/files` extension.